**Which parts of latency tuning for a Claude API app cost money?**

The timing runs do. To learn whether a change shortened the wait, you run the current setup and the changed one on the same tasks, and those calls spend real API money. The work that comes earlier is unbilled: reading the code and the logs, building a profile of where the time goes, listing the options and drafting diffs. `/claude-api latency-optimize` follows that split. When run bare, it does the reading and the profile without asking first, then states the expected cost of timing the candidate changes and asks for your approval. Nothing billed runs until you say yes or name a budget that covers it.